Normally, domains from settings files other than the managed one are able to merge into Claude Code's sandbox allowlist. One managed switch ends that merging and brings three more changes: certain repository settings are disregarded, the domains auto mode allows per command are disregarded, and a proxy port for the sandbox can come from managed settings alone. All of this holds for as long as `sandbox.network.allowManagedDomainsOnly` is `true`.